Consider an assistant that is helping someone design a recipe app's data model. The history is getting long and needs summarizing, but the next question should be answered right away. The regular compaction loop would hold everything up until Claude returned its summary. The alternative on the Claude API is to send the summary request off to the side, keep answering with the complete history, and substitute the compaction block when it shows up. This beta pattern is called background compaction, and it is also known as async compaction.